A brand that wants its product and feature names written the same way everywhere has several questions to settle. How is each name officially capitalized? When is the full name needed, and when will shorthand do? Does "the" come before the name? How are versions handled in copy? When must a trademark or registration symbol appear, and when is it left out? These five points appear under the heading "Product and Feature Names" in the brand-review skill of the marketing plugin, published in Anthropic's knowledge-work-plugins repository.